Minutes is the time that Anthropic's customer case study gives for generating a complex, multi-hundred-page scientific document complete with citations, figures and tables placed in the text. The capability is credited to agents built on Claude by Bluenote, a company whose AI agents handle technical documentation and regulatory workflows for life sciences organizations.